`GET /v1/memory_stores/{memory_store_id}/memory_versions` lists the memory versions of a Claude Managed Agents memory store, meaning the immutable snapshots taken whenever a stored text file changes. Redaction of a version and access to one memory by ID use `POST` paths:

```
GET    /v1/memory_stores/{memory_store_id}/memory_versions
POST   /v1/memory_stores/{memory_store_id}/memory_versions/{version_id}/redact
POST   /v1/memory_stores/{memory_store_id}/memories/{memory_id}
```

These endpoints are in public beta under the `agent-memory-2026-07-22` header. A request that also sends `managed-agents-2026-04-01` gets a 400.